**Where to send a Claude request routed through Australia or the US**

A developer who wants Bedrock's Australian regional endpoint for Claude starts the model ID with `au.`, provided that the model takes that prefix, and then needs a matching AWS region for the `bedrock-runtime` call. `ap-southeast-2` fills that role. The equivalent setup for the United States begins the ID with `us.`, and a region covered by that prefix is `us-west-2`. Both cases follow one rule for regional endpoints (CRIS): the region that receives the request lies within the prefix's coverage.